On the Claude Platform, the memory tool gives Claude a way to store information and consult it across conversations. Anthropic launched it in beta on September 29, 2025, the same day as Claude Sonnet 4.5 and the context editing beta. The beta requirement was later lifted: as of February 17, 2026, the memory tool no longer required a beta header.